An outcome grader finishes one iteration in a Claude Managed Agents session, and a `session.outcome_evaluation_ended` webhook reaches your endpoint. Searching that request body for `outcome_evaluations` turns up nothing. A `vault_credential.created` webhook likewise carries no credential secret, and no webhook body includes `stop_reason`. Anthropic sends only the event type and the IDs of the resources involved, and the handler is expected to fetch the referenced resource for its current state and details. This design is called a thin payload, and it is intentional. After a `.deleted` event there is no object left to fetch, so that event is treated as final.